Handler gating is the approval technique for Go applications that already use the Claude API SDK's beta tool runner. The handler is the function that executes a tool, and the check for a person's approval goes inside it. This is the exception to the general guidance, under which a tool call that needs human approval first is a reason to write a manual loop, where the application executes tools itself and sends back `tool_result` blocks.